`brand-voice` is the skill in Anthropic's Marketing plugin that covers brand voice documentation, voice attributes, tone adaptation, style guide enforcement and terminology management. A second skill in the same plugin, `competitive-analysis`, covers competitive research methodology, messaging comparison, content gap analysis, positioning and battlecard creation.